A museum's facilities coordinator, Lars, exports maintenance tickets with a script and always gets exactly 50, though he knows that there are many more. He looks for a total in the reply and finds none.

Both effects are normal for Jira Cloud's `/rest/api/3/search/jql`, as described in the `jira-api` skill of Anthropic's anthropics/claude-tag-plugins repository. The default `maxResults` is 50. It can go up to 5000, but only when just `id`/`key` is requested. The response has the shape `{issues, isLast, nextPageToken}` and contains no total count.

To collect everything, Lars passes the returned `nextPageToken` back in the next request and repeats. The token is absent on the last page, which tells his loop to stop.

```json
{"jql":"...","fields":["summary"],"maxResults":50,"nextPageToken":"..."}
```

The `jql` value holds his search query in JQL, Jira's query syntax for issues.